**Who can let Claude fix a team's pull requests?**

Having Claude commit fixes to a team's GitHub pull requests calls for one of two kinds of access in the Claude organization: an Owner role, or the Claude Ship Admin permission. Either one allows a person to set up the feature that does this work, PR Steward. Enabling it for the whole organization is only the first half of the job, because every repository must then have PR Steward turned on individually.